**Q: I always assumed Claude starts writing its reply the instant my message arrives. Is anything happening before that?**

Yes, quite a lot. Claude does not begin generating immediately. It first preprocesses your input in three steps:

1. It tokenizes the prompt, which means breaking the text into smaller units called tokens.
2. It creates an embedding for each token, which is a mathematical representation of that token.
3. It adds context based on the surrounding text.

Only after those three steps does Claude generate the actual output text. All three are work done on the input message. That input work is what Claude's prompt caching feature saves, so it can be reused when exactly the same content is sent again.